**My notes say Zero Data Retention never applies to Claude Managed Agents, however it's deployed. Are they accurate?**

Almost, but they miss one case. The general status of Claude Managed Agents, which is in beta, is not eligible for Zero Data Retention (ZDR), because sessions are stateful resources whose transcripts persist until you delete them.

The exception is self-hosted Claude Managed Agents under Legacy ZDR. In that arrangement the whole Managed Agents service runs on your own infrastructure, and you store the session data yourself. Note the exact wording when you update your notes: the exception names self-hosted Claude Managed Agents, the full service, and it holds under Legacy ZDR. A self-hosted sandbox is a different option, one that sets where sessions run.